**Renaming a Terraform-managed skill removes its version history**

Every version of a skill is deleted when the Anthropic Terraform provider replaces that skill, and two edits cause this: a new `name` in `SKILL.md` or a new `display_name` on the `anthropic_skill` resource. Deletion protection blocks both edits until you disable it. Since the provider reads that setting from state, apply the line below first, then make the rename in a later apply.

```hcl
deletion_protection = false
```